Step 3 of the `/chronology` skill in Anthropic's litigation-legal plugin (repository anthropics/claude-for-legal) is called "Extract events". For each document it identifies dated events of five kinds: emails, in which a sender told a recipient something; meetings, per a calendar entry or notes; decisions, per a memorializing document; filings or pleadings; and external events such as a contract signed, a product launched or a regulator acting. A document usually yields one event. Occasionally it yields zero, when it is undated or establishes no event, and sometimes several, as with a meeting summary covering several decisions.